Marisol manages the online shop for a ceramics cooperative, and her page designs depend heavily on product photographs. She is checking whether an AI design tool has any commands for pictures, and she also noticed two general-sounding commands that she wants to file correctly in her notes.

The Wonder plugin in the Claude marketplace, which lets Claude read and write designs on a canvas where each design is real code, has three image tools. They are `fetch_image_content`, `fetch_image_description` and `prepare_image_upload`. The first two share the `fetch_image_` prefix, one naming content and the other naming a description, while the third names an upload. The two general commands that Marisol noticed are the plugin's action tools, `list_actions` and `execute_action`. In her notes, then, she records three tools under images and two under actions, five names in total.